Lukas is building a small collection of Claude Code plugins on his laptop. Each time he wants to try it, he has been pushing to GitHub first, although everything he needs is already on disk.

`claude plugin marketplace add` accepts local paths, so he can register the marketplace, the place Claude Code installs plugins from, straight from his machine. The accepted forms are `./path`, `../path`, `/path`, and `~/path`. A path to a directory becomes a `directory` source, and a path to a `.json` file becomes a `file` source. Claude Code reads both in place.

```bash
claude plugin marketplace add ./my-marketplace
claude plugin marketplace add ~/work/marketplace.json
```

The first line creates a `directory` source and the second a `file` source. For his colleague on Windows, the `.\`, `..\`, and `C:\` forms also work.